Before screen-sharing with a client, Arjun wants his Claude Code agent team shown in one pane for that call only. His teammates normally open in split panes, though he can't find where he chose that.

The display is controlled by `teammateMode`, which can sit in user, project, local, or managed settings, for example:

```json
{
  "teammateMode": "auto"
}
```

If none of those files has it, Arjun should look in `~/.claude.json`, because Claude Code also reads a value that older versions left there.

For the call itself he doesn't have to edit anything. The `--teammate-mode` flag takes precedence over the key for one session, and the mode he wants is `in-process`, which runs teammates inside the main terminal pane.